Arranging a Model Context Protocol (MCP) project meeting involves setup, a calendar, an agenda and notifications, and all four are slated for automation. Important events are also meant to gain notifications in Discord and support for MCP bridges. Both pieces of work appear among the initial deliverables in the charter of the MCP Infrastructure Working Group, whose mission is to make routine administration self-service.